Looking for one generic settings class, a C# developer at a crossword puzzle publisher finds none. He wants to turn off web fetching for the clue-checking agent, and he worries that typed objects will send something different from the JSON his colleague tested.

The SDKs for Claude Managed Agents (beta, header `managed-agents-2026-04-01`) model each entry of the toolset's `configs` array as a union, with one member for each built-in tool, discriminated by `type`. In an SDK that takes typed values instead of plain dictionaries or hashes, that union is the element type of `configs` (`Configs` in C# and Go). He builds each entry from its per-tool member type, in this case the one for `web_fetch`.

The typing doesn't change the JSON that an entry serializes to, so his colleague's version remains a valid reference:

```json
{
  "type": "agent_toolset_20260401",
  "configs": [
    { "name": "web_fetch", "enabled": false }
  ]
}
```